**Q: Drafting the scope for a Claude API latency search. If I decide an option isn't worth testing, can I just leave it off the list?**

Write it down instead. Every lever (a possible latency change) that is left out gets its own line in the plan, with the reason right beside it.

Check that it really belongs outside, too, because a measured search takes in three groups: every lever that fits the shape of this workload, anything the user named specifically, and any newer levers that older guidance doesn't list. An option in one of those groups starts on the "in" side. Where your reason for excluding it is "not available", confirm that on the lever's freshly fetched documentation page, since the eval can never correct a skip.